**Q: I'm building a Zoom app with Claude and I keep guessing which OAuth scope each API call needs. Is there a lookup table somewhere?**

Yes. The Zoom plugin for Claude, kept under `partner-built/zoom-plugin` in Anthropic's knowledge-work-plugins GitHub repository, has one among the reference files of its OAuth skill. The file is `skills/oauth/references/granular-scopes.md`, and its tables pair Zoom API endpoints with the granular OAuth scopes listed for them. A typical row matches "List all Zoom Room Tags" with `zoom_rooms:read:list_tags:admin`. The tables are grouped by Zoom product, such as Zoom Rooms and Zoom Scheduler. The file credits Zoom's developer documentation at developers.zoom.us/docs/integrations/oauth-scopes-granular/ as the origin of the mapping.